**My dashboard expects one entry per day, like the legacy usage report produced. How do I rebuild that on the Usage and Cost Analytics API?**

Ask the beta Analytics API for `time_bucket_width=1d`, keep the `group_by[]` you used on the legacy Usage and Cost API, and page with `limit=1000`. In the Python SDK, a week by model looks like this:

```python
client = anthropic.Anthropic()

rows = client.beta.organization.analytics.usage.list(
    starting_at="2026-09-01T00:00:00Z",
    ending_at="2026-09-08T00:00:00Z",
    time_bucket_width="1d",
    group_by=["model"],
    limit=1000,
)

for row in rows:
    print(f"{row.starting_at} {row.group.model}: {row.usage.total_tokens}")
```

This sample doesn't sort by date. Adding `order_by=time&order=asc` to the request puts the days in sequence.

Next, collect the rows by `starting_at` and insert zeros for days that have none, because empty combinations produce no row. Don't zero-fill recent days, since their data may still be on its way.